What did Claude Cowork change about Mercado Libre's month-end close?

Anthropic's case study says Claude Cowork cut Mercado Libre's monthly financial close by a third and improved the company's internal reporting. It also changed the timing of what finance can see. The team can preview the close on demand instead of waiting until month end, which lets it spot shifts such as rising costs sooner and react faster.